**Q: We're kicking off a new Zoom project. We haven't picked which Zoom product to build on, and we'll need credentials sorted out too. Does `/start` in the Zoom plugin send those to two different skills?**

Yes, they have separate destinations. The `start` skill of the partner-built Zoom plugin for Claude (anthropics/knowledge-work-plugins) contains a routing table that maps what a user wants to do onto another skill in the plugin. A user who wants to choose the right Zoom surface for a new project, meaning the Zoom product or interface to build on, goes to `plan-zoom-product`. A user who wants to set up OAuth, tokens, scopes or app credentials goes to `setup-zoom-oauth`, which covers the auth model, scopes and redirect flow for a Zoom app.